An explicit scope statement tells Claude Sonnet 5 how widely an instruction applies. The model interprets prompts literally and does not silently generalize from one item to others, so a rule meant to cover many items should say so. A formatting instruction intended for a whole document, for example, can be worded like this:

```text
Apply this formatting to every section, not just the first one
```